**Q: OpenRush plugin for Claude: typical use cases?**

The OpenRush listing in the Claude marketplace gives four. It calls the plugin useful for finding keywords to target, seeing why a competitor outranks you, tracking your website traffic over time, or seeing which campaigns are paying off. OpenRush is a search engine optimization (SEO) and competitor analysis plugin that works with live search data. Per the listing, Claude can pull ranking data from live Google results through it and can also read your Google Search Console, Google Analytics and Google Ads, so the four uses span keyword planning, competitor comparison, traffic trends and campaign results.